**CVP Credential Management on cloud platforms**

Credential Management in Anthropic's Cyber Verification Program (CVP) lists the static credentials that are barred on each cloud platform, for Red Team Access and, by December 15, 2026, for Defense Access:

- Google Vertex: downloaded service account JSON key files.
- Azure AI Foundry: API keys and exported service principal client secrets or certificates.
- Amazon Bedrock: IAM user access key pairs (access key ID and secret access key).

Bedrock has one exception, for short-term Bedrock API keys that expire within 12 hours or the length of the Bedrock session, whichever is shorter.